# Walkthrough: one request during a regional outage

Suppose a Claude apps gateway spreads load over two AWS regions. Regional routing uses one Amazon Bedrock upstream (a provider entry in `gateway.yaml`) per region, each with its own `region:`. Here each also sets static `headers:`, which need Claude Code v2.1.277 or later on every replica.

```yaml
upstreams:
  - name: bedrock-east
    provider: bedrock
    region: us-east-1
    auth: {}
    headers:
      x-source: gateway-east
  - name: bedrock-west
    provider: bedrock
    region: us-west-2
    auth: {}
    headers:
      x-source: gateway-west
```

A non-US or AWS GovCloud (US) region would also need a `models:` block. A VPC or FIPS endpoint would go in the upstream's `base_url:`.

Now `bedrock-east` goes down and a `/v1/messages` request arrives.

1. The gateway tries `bedrock-east` with `x-source: gateway-east`. `/v1/messages` carries an upstream's headers on any provider, streamed or not.
2. It waits for a response to start. For providers other than `anthropic`, that wait can last one hour. Setting `timeouts.upstream_ttfb_ms` on gateway v2.1.295 or later cuts it for streaming requests only, and a non-streaming model request can wait the full hour regardless. A `provider: anthropic` upstream would be bounded by `timeouts.upstream_ttfb_ms`, which defaults to 120 seconds.
3. Once the attempt fails over, the request goes to `bedrock-west` with `x-source: gateway-west` alone, because a failed-over request carries only the receiving upstream's `headers:`.
4. The next request repeats all of this. For as long as `bedrock-east` is down, every request that reaches it tries it and waits for it to fail.

Token counting follows a separate rule: `/v1/messages/count_tokens` carries `headers:` only on providers other than `bedrock`, so neither upstream here sends them on it.